The workflow of the `financial-statements` skill, part of the finance plugin in Anthropic's `knowledge-work-plugins` repository, opens with three steps. Step 1 is to gather financial data. Step 2 is to generate the income statement. Step 3 is variance analysis, where the skill's instruction to Claude reads, "For each line item, calculate and flag material variances." A material variance is a difference large enough to require investigation.